**Quick check before I pitch this internally: who can get the Claude Tag API, and who does its read-only mode restrict?**

Only Claude Enterprise organizations can use the Claude Tag API. It is in beta, and its beta header is `experimental-claude-tag-2026-10-21`.

The read-only mode rules cover changes that people make by hand in claude.ai and in Slack, and they apply while the mode is on. Each kind of change is either allowed or refused. A refusal holds regardless of role, so an organization owner who tries a refused change, such as editing whether Claude is on (`enabled`), is refused like anyone else.